Viktor, a developer at a diagnostics lab, has always authenticated Claude Code with a key from his team's Claude Console organization. The lab's Claude Enterprise organization now has the HIPAA configuration applied, the setting that puts local-mode sessions under Anthropic's Business Associate Agreement (BAA). He asks whether he can carry on as before when test results with patient data are involved.

Claude Code with a Claude Console API key is still available, but such sessions run without the HIPAA configuration. Coverage depends on one property of the Claude Console organization, zero data retention (ZDR):

- **ZDR enabled:** covered under the BAA through ZDR, not through the HIPAA configuration.
- **ZDR not enabled:** not covered, so protected health information must stay out.

Viktor needs to confirm whether the Console organization that issued his key has ZDR enabled before he uses it for that data.